**A `user` role is not always user consent**

If Claude requests a refund, payment, or deploy right after a `user` message, the application can't assume that a person agreed to it. With async tools on the Claude API, the application itself may have sent that message once Claude's turn ended, purely to deliver results from calls that had been running. No human authored it, so it carries no approval. This is the case of a `user` message made up only of late results.